**My Zoom Meeting SDK bot on Linux gets `SDKERR_NO_PERMISSION` from `CanStartRawRecording()`. Is making it the host the only way out?**

It is one of three ways. The Linux transcription bot guide in the partner-built Zoom plugin (anthropics/knowledge-work-plugins) files this error under "Raw Recording Permission Denied" and lists three alternative fixes, any one of which is enough:

1. Make the bot the host or a co-host of the meeting.
2. Use a recording token from the Zoom REST API, through the `meetingLocalRecordingJoinToken` operation.
3. Have the host grant recording permission manually.

So according to that guide, a bot that is neither host nor co-host can still start raw recording, either with the recording token or with the host's manual grant.